**Q: I use the employment-legal plugin from Anthropic's claude-for-legal repository. If I ask it about unpaid overtime, does it just multiply the hourly wage by the overtime hours?**

No. The plugin's wage-hour-qa skill tells Claude not to answer from bare hourly wage × overtime hours, and says that shortcut commits the two most common errors the skill exists to catch. Step 2a of the skill provides a scaffold for these cases instead. The scaffold applies to back-pay computations, to unpaid-overtime computations, and to any question that turns on the "regular rate" under the Fair Labor Standards Act (FLSA). It has Claude build the regular rate from all non-excluded compensation and settle whether straight time was already paid for the overtime hours before computing.